**We revoked a customer-managed key last week and Compliance API transcript reads have returned 503 ever since. Should I report it to Anthropic?**

Not yet. While a customer-managed encryption key can't be used, the local session messages endpoint keeps returning "Captured content is temporarily unavailable" for content that the key cannot decrypt. Escalate that case only if the error continues while the key is usable.

For the other local session 503 conditions (index unavailable, retention overrides, unreadable tags, or captured content with no key problem behind it), the trigger is recurrence across runs. Contact your Anthropic representative then, and include the `request-id` header from the failed response, so log that header on every failure. To see whether a service-wide incident is under way, check status.anthropic.com.